**`client.beta().vaults()`: the vault namespace in the Anthropic Java SDK**

`client.beta().vaults()` is the entry point for vaults in Claude Managed Agents, a beta feature. A vault is the object that holds credentials for MCP servers. The namespace has `create` for making a vault and `archive` for retiring one. Nested under it, `credentials()` works on what a vault contains: `create` adds a credential and `update` changes an existing one.

```java
client.beta().vaults().create(vaultParams);
client.beta().vaults().archive(vault.id());
client.beta().vaults().credentials().create(vault.id(), credentialParams);
client.beta().vaults().credentials().update(credential.id(), updateParams);
```

The three params variables are a `VaultCreateParams`, a `CredentialCreateParams` and a `CredentialUpdateParams`.